Picture a router that measures each prompt to choose a model and then sends the prompt to Claude. Every user request produces two API calls, yet only the second is charged against the message creation rate limit. The measuring call goes to the token counting endpoint (`/v1/messages/count_tokens`), which has a separate requests-per-minute limit. Heavy message traffic likewise leaves that counting limit untouched.